**Where do memory failures show up for self-hosted agents?**

*Our alerting watches session events only. We're moving a Claude Managed Agents workload to a self-hosted environment with memory stores attached. Will those alerts catch a broken mount or a failed sync?*

No. In a self-hosted sandbox, the SDK worker (`EnvironmentWorker` in Python, TypeScript or Go) downloads each memory store under `/mnt/memory` and syncs it in the background. When mounting a store fails, or when a background sync fails, the worker writes a log line and tells the session nothing about it. An alert built on session events will therefore miss both kinds of failure. Point your alerting at the logs of the worker process, since that is the place where these problems are recorded.